Keeping a user's thinking alive after a conversation with Claude is the purpose that one Claude Marketplace listing claims for its plugin. The means is a persistent workspace in which research can be saved, content drafted, to-dos tracked and all of it sorted into folders. That listing belongs to Craft, which carries the tagline "Notes & second brain".